Management at a telescope retailer postpones a migration after the new signing files have gone live in the cluster. The developer of the stock-check tools has to return to the previous ones.

The Helm-installed Claude Enterprise MCP tunnel uses a certificate authority (CA) and key that the retailer supplied. `helm rollback` doesn't undo the new certificate. Going back works while the old CA is active and has more than 90 days left:

1. Set `certificates.caSecret` to the old Secret's recorded name.
2. Run setup: `helm upgrade` with `--set setup.force=true` at the recorded chart version and digest, or one full Argo CD sync with `setup.skip: false`, set back to `true` afterward.
3. Repeat the `openssl verify` check with the old `ca.crt`, restart the deployment, and wait until no old pod is left, all before anyone revokes the new CA.
4. Don't revoke the old CA. Revoke the unused certificate and delete the new Secret.